**How `@mcp.prompt()` reads a function**

`@mcp.prompt()` in the MCP Python SDK builds a prompt, a saved message on an MCP server, from three parts of the function beneath it. The function's name becomes the prompt's name. The docstring, the text in triple quotes, becomes the description. Each parameter becomes an argument, an input that a person fills in every time the prompt runs.

```python
@mcp.prompt()
def book_team_meeting(day: str) -> str:
    """Book the team meeting. Give the day as a date like 2027-03-01."""
```

Here the name is `book_team_meeting` and the argument is `day`.